**I heard there's a toggle in Claude Console for the Compliance API. Which kinds of organizations use it, and with what permissions?**

The **Compliance API** toggle is on the Compliance page, `platform.claude.com/data-controls/compliance`. Three organization types enable the API there:

1. **Standalone Claude Console organizations.** An organization admin turns it on, and the change takes effect immediately.
2. **Claude Platform on AWS organizations.** You need the Admin role, and your IAM principal needs the `UpdateComplianceSettings` action on `Resource: "*"`.
3. **Claude Models on Google Cloud (Anthropic managed) organizations.** You need the `roles/claude.admin` IAM role, and you open the Claude Console from the Google Cloud console.

Claude Enterprise organizations enable the API elsewhere: in claude.ai, or at admin.claude.com when the parent organization is enrolled in Centralized Management.